**Two Kubernetes clusters, two sizing outcomes**

One company runs self-hosted Claude Managed Agents in two Kubernetes clusters. Both leave `scheduler.max_concurrent_turns` at its default and keep dynamic workflows on. In this beta feature, an agent writes a script that starts many agents and combines their output, and the server executes it in the background as a workflow run.

*The support cluster* mostly serves ordinary sessions. Now and then a run has a dozen or so agents working together. Its operator asked whether those agents would eat into the allowance for other turns. They don't: a server runs up to 128 workflow agents in addition to its 128 other turns, so the two are counted separately. She also found that the recommendation of 4 vCPUs and 8 GiB wasn't triggered by her workload, since it concerns servers whose runs often approach 128 simultaneous workflow agents.

*The research cluster* launches wide runs daily, and they often sit just under 128 agents at once. Here the recommendation applies. The team doesn't use the Files API, so the memory target for each server is 8 GiB; adopting that API would add 1 GiB.

The research operator made two edits under `server.resources` in the server values file, and the two resources take different forms:

* Memory is expressed as a limit, in `limits.memory`, and was set to match the 8 GiB target.
* CPU is expressed as a request, in `requests.cpu`, and was set to match 4 vCPUs.

The clusters share the same scheduler default and the same ceilings. What separated them was how often their runs came near 128 workflow agents.